After a car dealership group's developer removed a sales-training project from claude.ai, its owner still had related conversations, and one would not accept new messages.

Delete project in the Compliance API (Claude Enterprise only) can leave some chats behind for a project in the new projects experience. One case follows an upgrade from a classic project: the delete can remove a chat's cloud session while the chat stays. Get chat messages still returns its messages, but the chat can stop taking new ones and lose content that only its session held. Affected chats can be in any project or none, and the delete response does not name them.

List the owner's chats without a `project_ids[]` filter, then delete the unwanted ones:

```
GET /v1/compliance/apps/chats?user_ids[]={user_id}
DELETE /v1/compliance/apps/chats/{claude_chat_id}
```

The second call also needs the `delete:compliance_user_data` scope.